**An edit to a linked config file is refused**

Sam keeps `config.yml` in each service folder as a symlink to one shared copy. When he asks Claude Code to change a timeout in `billing/config.yml`, the edit is refused, and he starts pasting changes in by hand.

He doesn't need to. If the path Claude asks to edit or write is itself a symlink, Claude Code's Edit and Write tools refuse the write and direct Claude to the link's target. Sam can skip that detour by naming the shared file's real path in his request.

The refusal doesn't stop every write through a link. A write can still pass through a symlink when a directory on the way to the file is a symlink, or when a Bash or PowerShell command does the writing. The outcome for those writes depends on where the resolved file sits relative to the working directories and protected paths.